**`inference_geo` across a multiagent roster**

`inference_geo` pins the geography that serves an agent's model requests, and in a Claude Managed Agents multiagent setup it has to be uniform. The coordinator agent and every member agent on its roster must all carry the same value, or all leave it unset. A coordinator pinned to `"us"` therefore needs each roster member pinned to `"us"` too.